**Recording a skipped strategic block**

A user's decision to pass over the strategic questions for a demand letter is written into the intake file. The entry looks like this:

```yaml
strategic_block: skipped        # answered | partial | skipped
skipped_reason: string | null   # captured if user provided one
```

The first line could instead read `answered` or `partial`, its two other possible values. The second line captures an explanation only when the user offered one and stays null when none was given. Both fields belong to the intake produced by `/demand-intake`, a litigation-legal skill in Anthropic's claude-for-legal repository.